A fundraising coordinator at an animal shelter has her donor analysis in a spreadsheet. A volunteer has his as a few charts, and the director has only a paragraph describing how she reached her numbers. All three want their work checked, and none wants to reformat it first.

The `/validate-data` command in Anthropic's Data Analyst plugin takes each of these as they are. The analysis to review can be a document or report in the conversation, a file (markdown, notebook or spreadsheet), SQL queries together with their results, charts together with their underlying data, or a description of methodology and findings.

The coordinator supplies her spreadsheet file. The volunteer provides his charts and the data behind them. The director's paragraph counts as a description of methodology and findings. Each uses the same form:

```
/validate-data <analysis to review>
```